Marisol builds the desktop app that a community theater uses for remote rehearsals. The director asked for a button that silences every AI feature during a run-through, without throwing away the summary or transcript produced so far.

The partner-built Zoom plugin in Anthropic's knowledge-work-plugins repository covers this for the Zoom Meeting SDK for Windows. Its example makes two checks on `IMeetingAICompanionController`, the object holding global AI Companion controls: `IsTurnoffAllAICompanionsSupported()` and then `CanTurnOffAllAICompanions()`. After both pass, it calls `TurnOffAllAICompanions(deleteAssets)`. The bool `deleteAssets` decides whether meeting assets are kept or deleted, so Marisol leaves it `false`, as the example does.

```cpp
if (aiCtrl->IsTurnoffAllAICompanionsSupported()) {
    if (aiCtrl->CanTurnOffAllAICompanions()) {
        bool deleteAssets = false;  // Keep or delete meeting assets
        aiCtrl->TurnOffAllAICompanions(deleteAssets);
    }
}
```

The support check spells "Turnoff" with a lowercase o, unlike the other two names.